A freelance developer has agreed to build a trivia game that a client's staff will play during team video calls. Before quoting a timeline, he wants to know which areas of Zoom's developer material he has to cover and which he can skip.

The In-Meeting Apps guide in the Zoom plugin, a Claude plugin in Anthropic's knowledge-work-plugins repository, lists three skills for building a Zoom App that runs inside a meeting. In this plugin, skills are kept under `skills/`. The three are:

- **zoom-apps-sdk**, the primary skill
- **oauth**, for authentication
- **zoom-rest-api**, for server-side API calls, marked optional

The guide chains them in this order:

```
zoom-apps-sdk  -->  oauth  -->  zoom-rest-api (optional)
```

He should plan around zoom-apps-sdk and oauth, then add zoom-rest-api if the game's backend needs to call Zoom's API from the server.